The `/review-contract` skill in the Legal plugin of Anthropic's knowledge-work-plugins repository opens its redline best practices with "Be specific" and "Be balanced". A redline is a proposed edit to contract wording. Being specific means giving exact language that is ready to insert, not vague guidance. Being balanced means proposing language that is firm on critical points but commercially reasonable. The skill's stated reason for balance is that overly aggressive redlines slow negotiations.